Attaching `cache_control` to a `tool_result` block for prompt caching, or otherwise editing that block before it joins the message history, needs access to it at the right moment. C# developers using Anthropic's automated tool loop do not currently have that access, because the block is assembled internally with no hook to change it. The limitation applies to the beta tool runner in the C# SDK for the Claude API.